**Finding Notion objects by title, or listing all of them**

To look up a Notion page or data source by its title, or to list every object that is accessible, one endpoint serves both jobs. Sending a `query` matches against titles and nothing else, and leaving `query` out returns the full list of accessible objects. Results can be narrowed with `filter:{property:"object", value:"page"|"data_source"}`, ordered with `sort:{direction, timestamp:"last_edited_time"}`, and paged with `start_cursor` and `page_size`. The notion plugin's notion-api reference in anthropics/claude-tag-plugins documents this endpoint as `POST /search`.